After a warehouse customer reported smoother operations, Tomás, who handles sales enablement at a logistics software firm, was asked to write up the story. His worry is overreach: quoting someone who has not agreed to it, or implying that the software caused every improvement.

The Content Writer Skills - Automations.app plugin for Claude includes `content-case-study-writer`, which its listing describes as drafting evidence-backed customer stories. Four qualities are named for those drafts: permission-aware quotes, before/after scope, attribution and transparent limitations. They line up with his concerns, since the quotes take permission into account, the before-and-after comparison has a scope, and limitations are stated openly. Tomás would add the plugin from the Claude marketplace and bring his evidence about the customer. What the skill produces is a draft of the story.